Before building on answers that skip up-front reasoning, confirm that the chosen model allows them. Two Haiku models do (`claude-haiku-4-5-20251001` and `claude-haiku-5-5`), as do three Sonnet models (`claude-sonnet-4-6`, `claude-sonnet-5` and `claude-sonnet-5-5`) and five Opus models (`claude-opus-4-5-20251101`, `claude-opus-4-6`, `claude-opus-4-7`, `claude-opus-4-8` and `claude-opus-5`). Covered Models carry restrictions on ZDR, for which the feature is otherwise eligible. Claude Platform calls this feature turning off thinking.